Priya leads a support team at a furniture retailer. Her agents spend the day switching between their help desk, where the tickets live, and Claude, where they think through answers. She wants to know whether the ticket work can happen inside Claude itself.

Because her team uses Zendesk, the relevant listing is Zendesk MCP Bridge, a plugin in the Claude marketplace. It brings live Zendesk Support workflows into Claude. Its one-line summary names four kinds of work: "Triage, investigate, update and report on Zendesk tickets."

To get it, Priya opens the plugin's page at claude.com/marketplace/plugins/zendesk-mcp-bridge and chooses Add to Claude. Using the plugin also requires enrollment in the Zendesk Bridge Open EAP, which is done from Zendesk Admin Center > AI > External AI.